A bookkeeper starts a fresh Claude chat in Excel for nearly every client task, several a day. She has been treating the history list as an archive, and now a conversation about a spreadsheet from last quarter is no longer there.

Claude for M365 limits how much chat history it retains on a device. It uses two stores, `claude-chat-history` and `claude-chat-history-second`, and each holds the 50 most recent conversations per user, per organization, per Office app. Anything older is deleted automatically by the add-in. Since the count is per app, her many Excel chats push out older Excel chats and leave her Word or PowerPoint conversations alone. At her pace, the Excel list covers only recent work, so results she needs long term belong in the workbook or another file.